`ERR_FILE_NOT_FOUND` is all the new browser tab says. A developer of a wedding seating-chart agent had just asked for a browser view of his Claude Managed Agents session with `ant beta:sessions connect --web`, and he assumes the single-use link is now spent.

The error comes from how the viewer is launched. The latest version of the `ant` CLI opens it through a file in the system's temporary directory, and that file redirects the browser to the real URL. A browser that can't access that directory shows "File not found", `ERR_FILE_NOT_FOUND` or a similar error in place of the viewer.

The failed attempt doesn't count as opening the URL, so the link is still good. He copies it from the terminal and pastes it into the address bar of a browser on the same machine, within 2 minutes of the CLI printing it.